**When the Ruby MCP client creates its Anthropic client**

Constructing an `MCPClient` in the Ruby MCP (Model Context Protocol) tutorial creates no connection objects: every reference begins as nil. The Claude API client appears only when something first needs it. Its API key comes from the environment, filled from `.env` by `dotenv`; keep that key secure and add `.env` to `.gitignore`. The lazy initialization lives in the `anthropic_client` method.

```ruby
require "dotenv/load"

def anthropic_client
  @anthropic_client ||= Anthropic::Client.new(api_key: ENV["ANTHROPIC_API_KEY"])
end
```